An engineer on a video-captioning platform wrapped his Access Transparency log check in a generic handler that files unsuccessful calls under "bad request, fix the client." He wonders whether that bucket suits a case where the log cannot show that it builds on a snapshot it signed for his organization earlier.

It does not. The transparency log, a beta feature read through the Compliance API by eligible Access Transparency customers, is append-only. Its signed checkpoints let a holder demand proof that everything covered remains unchanged and in order. That proof comes from `GET /v1/compliance/transparency_log/consistency?from={size}`.

When the log is unable to prove that it extends a checkpoint it once signed for him, the outcome is a verification failure. His handler should record it under that label and keep it apart from usage errors.